**Which `anthropic-beta` value goes on `/v1/files` and `/v1/skills` requests? I remember those being beta, and I'm using them next to Managed Agents.**

None. The Claude Files API (`/v1/files`) and Skills API (`/v1/skills`) are out of beta and need no `anthropic-beta` header. They require only what every endpoint does: an `anthropic-version` header, for example `2026-10-21`, and an API key in `x-api-key` or as `Authorization: Bearer <key>`.

Claude Managed Agents endpoints differ, as they do require a beta header. Agents, environments, sessions, vaults, deployments and deployment runs use `managed-agents-2026-04-01`, while memory store endpoints use `agent-memory-2026-07-22`. In an application that mixes them, creating a session takes the beta header and uploading a file or creating a skill does not.